Shift handover summaries at a quarry come from a Java module that runs inside an application server, and the server supplies its own JSON library. The developer has confirmed that the supplied release is well inside the supported range, yet the Claude client still throws a version exception. He was about to fork the client code to strip the test out.

No fork is needed. The Anthropic Java SDK checks at runtime whether Jackson, its JSON serialization library, is a compatible version (2.13.4 or higher). `checkJacksonVersionCompatibility`, available on both `AnthropicOkHttpClient` and `AnthropicOkHttpClientAsync`, lets him disable that check. It exists for his exact case: the exception was thrown, and the developer is certain that the version is compatible.

The setting comes with a warning. Once the check is off, there is no guarantee that the SDK works correctly. A developer who merely hopes the version is fine should upgrade Jackson instead.